**Q: I have about a dozen repos and they all go through the same LLM gateway. Do I really have to configure Claude Code in each one?**

No. Use your user-level settings file, `~/.claude/settings.json`, which applies to all of your Claude Code projects. On Windows the same file is at `%USERPROFILE%\.claude\settings.json`. Add the gateway address and credential to its `env` block once:

```json
{
  "env": {
    "ANTHROPIC_BASE_URL": "https://llm-gateway.example.com",
    "ANTHROPIC_AUTH_TOKEN": "sk-gateway-key"
  }
}
```

Replace the values with the ones from your gateway team, and use `ANTHROPIC_API_KEY` instead if they described the credential as an API key. The per-project alternative is `.claude/settings.local.json`, which covers one project only.